**Claude Code exits at startup after gateway sign-in**

Claude Code can exit at startup even though the developer has already signed in to a Claude apps gateway. The machines at risk are those with an API key, an auth token, or `apiKeyHelper`. One cause is on the gateway side: its policies, which deliver managed settings to signed-in developers, include a key that should have been left out. Check those policy-delivered settings for `forceLoginMethod` and `forceLoginOrgUUID`, and remove both, since either one alone can trigger the exit.